Two teams at a veterinary supply wholesaler both need Claude to read supplier price sheets, which arrive as PDF files. The purchasing team's service calls Claude through Amazon Bedrock's Converse API. The catalog team's service uses Bedrock's InvokeModel API. A developer on the purchasing side assumes one of the two services will have to be rewritten, and has started sketching a step that flattens each sheet to plain text first.

Neither change is needed to get PDFs to Claude. On the `bedrock-runtime` endpoint, PDF support is available through both APIs, so each team can send PDFs with the API it already uses. One limit affects how the files are supplied: `bedrock-runtime` does not support URL sources for documents or the Files API, so neither service can point Claude at a link to a price sheet or at an uploaded file.